Having asked about a country in the past does not excuse a team from briefing outside counsel again; the repeat briefing serves as a currency check rather than a first contact. To keep it tracked, Claude is told to log the briefing request as one open item in the expansion tracker, the persistent list of open items for the project. Outside Counsel is the owner, the status is open, and the questions field holds the entire agenda. Both rules come from Step 4 of the international-expansion skill in Anthropic's employment-legal plugin.